**Need to pause all Inference hooks inspection for a maintenance window. Will I lose my endpoint setup?**

Your configuration is kept. Turn off **Enforce verdicts**, the main control for Inference hooks in a Claude Enterprise organization, and all checks stop. While it's off, none of the check switches (**Check prompts and tool calls**, **Validate tool calls**, **Check files** and **Send file content**) sends anything. While it's on, Claude is gated on your AI security server's verdict for each check that you enabled.

Plan for the delay in both directions. A change takes about a minute to reach every Anthropic server, and requests already in flight complete under the old setting. Wait that long before you take the server down.